A text loop that prints nothing during Claude API streaming in Ruby may be running on a stream that was already consumed. In the Ruby SDK this happens when `stream.accumulated_message` is called first on the object from `client.messages.stream`, leaving the text helper with nothing to yield. Moving `stream.text` ahead of `stream.accumulated_message` avoids the problem.

```ruby
# Wrong order: the loop yields nothing
message = stream.accumulated_message
stream.text.each { |text| print(text) }

# Right order, on a new stream
stream.text.each { |text| print(text) }
message = stream.accumulated_message
```